**What does Kindora actually do for nonprofits?**

Kindora helps nonprofits with grant prospecting, which means working out which funders are worth approaching. Co-founded by Justin Steele, the company uses Claude to build AI-powered prospecting that evaluates funder fit the way a program officer, the person on the funder's side, would. It filters thousands of potential matches down to the few worth pursuing. Anthropic's Kindora case study says existing tools are often expensive and blunt, returning thousands of matches that a small team has no capacity to evaluate. Kindora is aimed at small and mid-sized nonprofits that can't afford enterprise prospecting tools or the staff to run them.